**/account-research**

/account-research is one of the skills in the Sales plugin for Claude Cowork. It researches a company or a person and returns actionable sales intel. The plugin offers it alongside /call-prep, the skill that prepares a user for a specific sales call with account context, attendee research and a suggested agenda.